OpenTelemetry (OTEL) logging in Claude Code picked up new data over three releases. Version 1.0.28 added the attributes `terminal.type` and `language`. Version 1.0.39 added an Active Time metric. In version 1.0.51, the OTEL resource began including `os.type`, `os.version`, `host.arch` and `wsl.version`, the last of these only when running on Windows Subsystem for Linux.